Regenerating the signature on the server side is the fix that the Zoom plugin for Claude recommends when a JWT (JSON Web Token) may be malformed or may have expired. In the plugin's Video SDK troubleshooting reference, a bad or expired JWT is named as the possible cause of a failed attempt to join a Zoom Video SDK session, one that reports the error "Invalid signature".